**Q: `BetaToolRunner` has "Beta" in its name, so I expected it in `Anthropic.Models.Beta.Messages`. Where is it really?**

Look under `Helpers` instead of `Models`. In the Anthropic C# SDK for the Claude API, `BetaToolRunner` is in `Anthropic.Helpers.Beta`, together with the other beta helper utilities:

```csharp
using Anthropic.Helpers.Beta;
```

`BetaToolRunner` is the beta helper that runs tool execution loops automatically when you use tools with Claude. The namespace you tried, `Anthropic.Models.Beta.Messages`, holds the beta-endpoint types such as `BetaMessage`, the `BetaTool*` classes and the beta `MessageCreateParams`. The shared `BetaTool` prefix is misleading here, since the runner is a helper and lives in the helpers namespace.